**Q: Before deploying to our Claude Enterprise MCP tunnel, how can I tell that my cert covers the right names and that I haven't paired it with the wrong key?**

Run two OpenSSL 3 commands where you keep `tls.crt` (the server certificate) and `tls.key` (its key):

```bash
openssl x509 -in tls.crt -noout -ext subjectAltName
[ "$(openssl x509 -in tls.crt -noout -pubkey)" = "$(openssl pkey -in tls.key -pubout)" ] && echo "key matches"
```

The first lists the certificate's subject alternative names. Each route's hostname, or the wildcard for your tunnel domain, must appear as a `DNS:` entry. The second compares the certificate's public key with the one derived from `tls.key`. It must print `key matches`, and it must do so with no passphrase prompt. If OpenSSL asks for a passphrase, the key check has not passed.